**Getting typed results from Claude Code in a workflow**

A GitHub Actions job that needs typed output for automation does not have to parse the whole execution log of a Claude Code run. Although the Claude Code Base Action README shows such log parsing in its PR review example, its stated preference for this purpose has two parts. Pass `--json-schema` among the CLI arguments in `claude_args`, then take the resulting JSON string from the step's outputs at `steps.<id>.outputs.structured_output`.